The tools available to Claude in a Slack channel depend on more than attach and detach requests. A channel's relationship to other workspaces counts too. Once the channel is shared with another workspace, the set of Claude Tag Bundles (named sets of access for Claude) in effect there changes. This shared-channel difference is something to account for when using the Claude Tag API, which is in beta and limited to Claude Enterprise organizations.